The `extensions` skill in the incident.io plugin for Claude sets up, explains and troubleshoots incident.io extensions. Extensions come in two forms: plugins of skills, and connectors, which are MCP servers or HTTP APIs. Both give incident.io's agents an organisation's own knowledge and tools.